If your application knows best when a tool conversation should be condensed, the tool runner (the beta Claude SDK loop helper) can compact on request, just before its next turn. Supply the beta header that on-demand compaction needs, and keep any `compact_20260112` entry out of `context_management`, because that entry blocks it. Then call the helper for your language: Python `compact_before_next_turn()`, Ruby `compact_before_next_turn`, TypeScript, Java or PHP `compactBeforeNextTurn()`, C# or Go `CompactBeforeNextTurn()`.